Choosing user-defined client tools on Claude Platform means taking on two jobs. The developer's application executes each tool that Claude requests, and it also drives the agentic loop: while `stop_reason` is `"tool_use"`, it runs the operations named in the `tool_use` blocks, sends the outputs back as `tool_result` blocks, and continues the conversation. This approach is the one to pick for custom business logic, internal APIs and proprietary data. Claude receives the developer's schema and the returned results, never the implementation.